**Reading, writing and discarding persistent notes**

Keeping notes across conversations takes four abilities: making a file, reading it, updating it and removing it. In the Claude API, Claude gets all four through six commands that operate on files in `/memories`. An agent tracking a migration might `create` a progress file, `view` it in a later session, revise it with `insert` or `str_replace`, `rename` it when the project changes title, and `delete` it at the end. These six commands belong to the client-side memory tool.